"Which parts of my request is Claude's earlier reasoning tied to?" asks the developer of a wedding-seating planner on Claude Sonnet 5.6, who wants to know what she may safely touch between turns. The answer is everything ahead of it. When Claude writes a thinking block, its reasoning is about exactly the content that came before: the `system` prompt, the `tools` definitions, and every earlier message. That content is called the block's prefix.

On a model with preserved thinking such as Claude Sonnet 5.6, the prefix check compares this prefix whenever the block is sent back. A block written after the guest list was discussed therefore depends on the guest-list message, the system prompt, and the tool definitions all staying as they were. A revised guest list goes in a new message at the end.